Events belonging to one thread of a Managed Agents session can be read in two forms with the Anthropic Rust SDK: as a page or as a stream. The page form is `list(EventListParams)`, a GET on `/v1/sessions/{session_id}/threads/{thread_id}/events` that produces `Page<BetaManagedAgentsSessionEvent>`. The stream form is `stream(EventStreamParams)`, which produces `EventStream<BetaManagedAgentsStreamSessionThreadEvents>`. Sending is not available at the thread level, since `send` appears only on the session-level `client.beta().sessions().events()`. Both thread-level reads live on the beta accessor `client.beta().sessions().threads().events()`.

```rust
// params: EventListParams
client.beta().sessions().threads().events().list(params).await
// Page<BetaManagedAgentsSessionEvent>
```